**Adding Auto mode rules without losing the built-in ones**

Custom rules for the Auto mode safety classifier in Claude Desktop on 3P can displace the built-in rules if an `environment`, `allow`, or `hard_deny` list is written carelessly. Putting `"$defaults"` first in every list prevents that. A team that names its ticket tracker, permits ticket work and forbids package publishing writes all three lists that way under the `autoModeRules` key:

```json
{"autoModeRules": {
  "environment": ["$defaults", "Key internal services: the ticket tracker at tickets.example.corp"],
  "allow": ["$defaults", "Creating and updating tickets in the ticket tracker is allowed: routine support work"],
  "hard_deny": ["$defaults", "Never publish a package"]
}}
```